HumanLayer found a pattern in teams adopting Claude Code: once an engineer masters the tool, the productivity gains are large enough that the real challenge becomes organizational, namely scaling those workflows across whole teams. Dexter Horthy put it this way in November 2025: "It's a communication, collaboration, tooling, and management problem. You have to rewire everything about how your team builds software."